Teams that run service management on ServiceNow will find its MCP server included with Anthropic's Operations plugin, from the knowledge-work-plugins repository. Those using Zendesk, Freshservice or Jira Service Management will see their tools listed as other options rather than as included servers. All four products fall under one connector category, ITSM, which the plugin's files refer to with the placeholder `~~ITSM`.